The `customer-inquiry-intake` skill, part of Anthropic's Claude for Manufacturing plugin in the GitHub repository anthropics/claude-plugins-official, fixes the order of its intake work. Its manufacturability constraint check, which tests whether the plant can build a part as specified, runs before any questions go to the customer and before the bid/no-bid call. The ordering has two effects. A job that cannot be built as specified is caught at intake rather than after someone has spent hours pricing it, and the plant never questions a customer about a part it physically cannot make.